`request_id`, `session_id`, and `tenant_id` are opaque identifiers in the Inference hooks prompt frame, the JSON body Anthropic posts to a Claude Enterprise organization's AI security server before inference. Each has its own scope:

- `request_id` (string) identifies the frame and equals the `webhook-id` header.
- `session_id` (string or null) identifies the conversation, when one exists.
- `tenant_id` (string or null) identifies the organization.

Don't parse `session_id`. For Claude Code it is a best-effort value asserted by the client.